# Comparison: Traditional Code Review and Graphite's Claude-Powered Reviewer

Anthropic's customer case study on Graphite, a developer platform, calls code review a critical bottleneck in modern software development. It contrasts big tech companies like Google and Facebook, which have sophisticated internal tools for the process, with most engineering teams, which struggle with basic GitHub workflows. The table sets the case study's picture of ordinary review beside its reported results for Graphite Reviewer, Graphite's AI reviewer built on Claude. A pull request is a proposed code change submitted for review.

| Aspect | Traditional review | Graphite Reviewer |
|---|---|---|
| Wait for feedback | Hours or days without proper tools; 1 hour is the baseline for the speed comparison | 90 seconds, a 40x faster feedback loop |
| Share of pull requests commented on | One in three receive human comments, which the case study calls the industry standard | One in five received actionable feedback, described as nearing that standard |
| After a problem is found | Another time-consuming cycle of fixes and re-reviews | An automatically generated fix suggestion, implemented with a single click |

Volume is also reported: the reviewer supported hundreds of thousands of pull requests across Graphite's customers.

Two customers spoke about the combination of speed and quality. Nik Koblov, Head of Engineering at Ramp, said, "The AI reviewer's automatic comments catch subtle errors before they become bugs, helping us maintain quality without slowing down." Brian Michel of The Browser Company said, "I'm able to iterate faster and produce something that is workable faster."